**A colleague swears you pass the goal and rubric as arguments when creating a Claude Managed Agents session. True?**

Your colleague is half right. `sessions.create()` has no outcome field. An outcome (a task plus the rubric it is graded against) always travels as a `user.define_outcome` event. You can send it after creation, or make it a single entry in `initial_events`, which turns two calls into one round trip. The event and its rules are the same either way. In Python, where `outcome_event` is that event's dict:

```python
# Option 1: send it to an existing session
client.beta.sessions.events.send(session_id=session.id, events=[outcome_event])

# Option 2: include it at creation
session = client.beta.sessions.create(
    agent=AGENT_ID,
    environment_id=ENVIRONMENT_ID,
    initial_events=[outcome_event],
)
```